Devin manages software for a small research group and has to explain to colleagues what they are getting. One colleague keeps pasting the same long instructions into chats, and another copies database results into Claude by hand.

Claude Science relates to both habits through how it is built. It is a set of plugins, and a plugin can bring two kinds of things: skills and connectors.

A skill is a set of instructions that Claude loads when a task calls for them, which is the piece that corresponds to the first colleague's pasted text. A connector lets Claude use an outside service, which is the piece that corresponds to the second colleague's manual copying. Devin can therefore describe Claude Science in one line: plugins inside Claude that carry instructions (skills) and access to outside services (connectors).